**`tool_reference` and `tool_definition` in Claude API system messages (beta)**

A `tool_reference` inside a `tool_addition` block offers an already declared tool by name, while a `tool_definition` defines a new tool. One system message can hold both, as below. Defining a tool needs the beta header `inline-tools-2026-09-15`.

```json
{
  "role": "system",
  "content": [
    {
      "type": "tool_addition",
      "tool": { "type": "tool_reference", "name": "search_tickets" }
    },
    {
      "type": "tool_addition",
      "tool": {
        "type": "tool_definition",
        "definition": {
          "name": "get_weather",
          "description": "Get the current weather in a city.",
          "input_schema": {
            "type": "object",
            "properties": { "city": { "type": "string" } },
            "required": ["city"]
          }
        }
      }
    }
  ]
}
```